**Q: One of my Claude Code hooks prints a very long report. I believe that past some size it stops going straight into context and ends up in a file. Is that so?**

Yes. Claude Code 2.1.89 changed how large hook output is handled. Output over 10,000 characters is saved to disk instead of being injected directly into context. In its place come two things: the file path where the output was saved, and a 2,000-character preview. So a hook that emits, say, 15,000 characters crosses the 10,000-character threshold and is represented by the path and the preview rather than by its full text.